**Q: Curious what the Anthropic Python SDK's OpenTelemetry spans look like before I commit to anything. Can they just be printed?**

They can, with OpenTelemetry's console exporter. Create a `TracerProvider`, attach a `SimpleSpanProcessor` that wraps a `ConsoleSpanExporter`, and register the provider before making the call:

```python
from anthropic import Anthropic
from opentelemetry import trace
from opentelemetry.sdk.trace import TracerProvider
from opentelemetry.sdk.trace.export import ConsoleSpanExporter, SimpleSpanProcessor

provider = TracerProvider()
provider.add_span_processor(SimpleSpanProcessor(ConsoleSpanExporter()))
trace.set_tracer_provider(provider)

Anthropic().messages.create(
    model="claude-opus-5-6",
    max_tokens=1024,
    messages=[{"role": "user", "content": "Hello, Claude"}],
)
```

`TracerProvider` is imported from `opentelemetry.sdk.trace`, while the processor and the exporter both come from `opentelemetry.sdk.trace.export`. Once the provider is registered, the `messages.create` call to `claude-opus-5-6` is traced and each span is printed to the console.